**Preflight checklist before enabling async tools in Claude Managed Agents**

Async tools allow an agent to work and answer messages while tool calls are still running. They are requested with `async_tools` set to `{"type": "enabled"}`. Work through these checks first.

**1. Is the tooling current?** Install the latest version of your SDK or of the `ant` CLI. The field doesn't exist in older versions.

**2. Is the component that serves tool calls current?** Where `EnvironmentWorker` or the session tool runner handles the calls, update it first and enable async tools afterward.

**3. Does the platform qualify?** Keep async tools off on Amazon Bedrock and on a self-hosted Claude Managed Agents server. Check which self-hosted setup you have, since that server isn't the same as a self-hosted sandbox.

**4. Does the model qualify?** A model without support for async tools means they stay off.

**5. Is the client new?** The feature suits new sessions and deployments. A client that already exists was written for a different way of answering calls, so leave the feature off for it.

**6. May work continue during a human decision?** If everything has to halt while a person decides, don't enable the feature. An approval would pause one call, not the agent.

**7. Session or scheduled deployment?** A scheduled deployment takes `async_tools` when you create it and when you update it. The session of each run copies the value, so an edit takes effect with the next run. Expect the API's model support check when you switch the field on, and again whenever you change the deployment's agent while the field is on.